**`notify_when_idle`: who can subscribe and to what**

`notify_when_idle`, the `SendMessage` input that requests one notice when a session next goes idle or exits, is restricted on both ends in Claude Code. Only the Claude in your main conversation can subscribe, and only to your sessions on this machine, with v2.1.236 or later in both. If Claude asks for a notice from any other target, such as a teammate, a subagent, or a session beyond this machine, Claude Code refuses the whole call, including any message attached to it.